Copying a colleague's environment setup, a developer on a chess-coaching site inherits a long list of permitted hosts and switches. Her agent only annotates game records, and she wonders how much of that list it really requires.

In Managed Agents, the environment's network settings are part of its cloud config. The C# SDK gives an environment limited networking when a `BetaLimitedNetworkParams` object is assigned to `Networking` inside `BetaCloudConfigParams`. The beta call looks like this:

```csharp
using Anthropic.Models.Beta.Environments;

var environment = await client.Beta.Environments.Create(new()
{
    Name = "chess-env",
    Config = new BetaCloudConfigParams { Networking = new BetaLimitedNetworkParams() },
});
```

Three settings, `AllowedHosts`, `AllowPackageManagers` and `AllowMcpServers`, should be set only if the job needs them. For annotating games she leaves all three out, and she adds one later only when a task calls for it.